A sales operations lead named Tomás volunteers his own Salesforce username and password so that the company's AI assistant can look up customer accounts. The IT administrator setting up Claude Tag tells him that his login isn't needed.

The Claude Tag Salesforce connector doesn't borrow any person's login. Claude connects to Salesforce with a credential of its own, and the connector authenticates through the OAuth 2.0 client credentials flow. In practice, the administrator creates a connected app (or External Client App) in Salesforce with that flow enabled, assigns a dedicated integration user as the app's run-as user, and enters the app's Consumer Key and Consumer Secret as the client ID and client secret in the Claude Tag connect form. Tomás keeps his account to himself.